**An end user's words can count as yours in Claude Managed Agents**

Copy a customer's request into a `user.message` event, or into the description of a `user.define_outcome` event, and the server reads it as the developer's own intent. That text can turn a would-be denial into an allowed call, even when the customer is untrusted; only some calls stay high-risk regardless. Tools that this customer should not run unreviewed need `always_ask`, which pauses for approval. The risk arises under the `auto` permission policy, where the server evaluates each tool call.